**Still on Claude Opus 4.7. Give me the short version: what do I gain and give up with Claude Opus 5.6?**

You gain a lower price, since Claude Opus 5.6 costs less per token than Claude Opus 4.7. Three behavior differences stand out for Messages API code:

- Thinking is always on in Claude Opus 5.6.
- Forcing a tool call is not possible.
- The default effort is lower than on Claude Opus 4.7.

That summary, cheaper tokens included, also describes a move from Claude Opus 4.8. These aren't the only changes, so use the migration checklist for your starting model, because swapping in `claude-opus-5-6` alone can turn working requests into 400 errors.